**We have a Claude directory listing plus a separate enterprise URL for our MCP server. Who explains the two options to customers?**

You do. A developer who offers both an Anthropic directory listing and a separate custom connector URL should document both paths in their own product docs. The custom connector, which customers add to Claude by URL, has no in-product discovery, so they won't find it by browsing or searching.

Each path has a link you can share. The listing uses your slug:

```text
https://claude.ai/directory/connectors/SLUG
```

The enterprise URL can use an install link that prefills the **Add custom connector** dialog, with the server URL percent-encoded:

```text
https://claude.ai/customize/connectors?modal=add-custom-connector&connectorName=NAME&connectorUrl=ENCODED_URL
```

That install link only prefills the form. The user reviews the values and confirms before anything is added.